**Q: I've done SEO audits for years and assumed the audit skill in Atlan's AEO Skills plugin covers a whole domain in one go. Does it?**

It doesn't. The `aeo-audit` skill in Atlan's "AEO Skills: AI Visibility Audit and Reports" plugin, listed in the Claude marketplace, audits one page of your own site. For that page it addresses three questions: whether AI search can reach and read it, whether the page answers its question, and what to improve. The skill is meant for requests such as an AEO (answer engine optimization), GEO (generative engine optimization) or AI SEO audit. Like the rest of Atlan's plugin, it reports and advises and does not write or publish content.